**What does the word "reliable" add in "reliable knowledge cutoff"? And what are the dates for the current Claude models?**

The reliable knowledge cutoff marks the date through which a model's knowledge is most extensive and dependable. It's listed separately from the training data cutoff, although for Claude Fable 5.2 the two fall in the same month, June 2026.

| Model | Reliable knowledge cutoff |
| :-- | :-- |
| Claude Fable 5.2 | June 2026 |
| Claude Haiku 5.5 | June 2026 |
| Claude Opus 5.6 | October 2026 |
| Claude Sonnet 5.6 | October 2026 |

The date doesn't follow price. Claude Fable 5.2, the most expensive of the four, shares its cutoff with Claude Haiku 5.5, the cheapest, while Opus 5.6 and Sonnet 5.6 reach four months further.